An angel investor reviews a young company with paying customers and only two people on staff, and she wonders whether such a small team signals weakness. Anthropic's "The founder's playbook: Building an AI-native startup" contrasts two models. The traditional one assumed a company had to hire engineers to build, salespeople to sell and ops people to run the business, and it treated headcount as a sign of organizational momentum and product maturity. Early-stage startups in 2026, the playbook says, are extremely lean by design, often just the founder alone or a team with a few others. By centering both technical and organizational development on AI as infrastructure, it argues, these startups can reach product validation, early revenue or even profitability before scaling the team. On that view, two employees and early revenue fit the 2026 pattern.